**Giving groups access to an Anthropic-issued grant**

To let chosen groups use a grant that Anthropic has issued to a Claude Enterprise organization, an Owner or Primary Owner fills in two tabs of a custom role. The Details tab takes the Role name and the Groups. The Models tab contains a Grants section with one checkbox per grant, and "Save" completes the change. A new role begins with "Add role"; an existing one opens through "Edit role" in the three-dot menu ending its row. Both options are found on claude.ai or in the Claude Desktop app under Organization settings > Roles.